Fanning 200 reports out to parallel agents and merging their findings gets through the pile quickly and covers all of it, but in a Claude Managed Agents (beta) dynamic workflow run the gain in quality comes from elsewhere: having each item reviewed. That reasoning stops at the run's items. A tutoring solver taking one problem at a time gets no extra graders or re-check pass unless the user explicitly asks for a checker. The rule for such agents, "Not for one question at a time", is unchanged by per-item review.